**Q: Does /clean_gone in the Commit Commands plugin delete old branches on the remote?**

It works in the other direction. In Commit Commands, a git workflow plugin in the Claude marketplace, this command removes local branches:

```
/clean_gone
```

The branches it targets are those that have already been deleted from the remote repository but still exist in your local copy. Suppose a feature branch was deleted on the remote and your machine still lists it. Running `/clean_gone` removes that leftover local branch. The remote deletion is what makes a branch eligible, and the cleanup itself happens on your side.